**I'm about to let Claude edit some files I really care about through the text editor tool. What if an edit turns out to be wrong?**

Have a backup in place before the edit happens. With the Claude API's text editor tool (`str_replace_based_edit_tool`), your application performs the file changes, so your code is where recovery gets built. Create backups before making changes in general, and always create one before allowing edits to important files.

A natural home for this is the set of helper functions that read, write and modify files for the tool. For example, when Claude sends a `str_replace` or `insert` command for `primes.py`, the helper saves a copy of the file first and only then applies the change. If the result is a mistake, you restore from that copy.